Before sending a debug log to someone else, read it for secrets. An error message, or a field that isn't marked sensitive, can still contain one. Logged API requests and responses do have schema-marked sensitive fields and the provider's own credentials redacted, which the Anthropic Terraform provider handles in the logs that `TF_LOG_PROVIDER=DEBUG` turns on.